One-byte-off error offsets appeared in Run 2 of the Claude Code Migration Kit because `_` was accepted at the start of an identifier. The kit notes that a target language's "is alphabetic" helper can differ from C's `isalpha()` on underscore and locale, so using it unchecked is unsafe for fidelity. Teams porting from C-family languages are advised to fix explicitly which characters may start an identifier and which may continue one. The advice forms the `isalpha()` example row in `templates/RULEBOOK.md`.